# Comparison: upstream adapter and repository code in the CopilotKit finance assistant

The finance assistant quickstart (`managed-agents/copilot-kit-ag-ui` in anthropics/claude-quickstarts) pairs Claude Managed Agents, the agents Anthropic runs with server-side sessions and sandboxed tools, with a chat rendered by CopilotKit. Its work is split between an upstream adapter package and the code kept in the quickstart's own directory.

| Responsibility | Where it lives |
| --- | --- |
| One AG-UI thread for each managed session | `@ag-ui/claude-managed-agents` |
| Token streaming | `@ag-ui/claude-managed-agents` |
| Tool activity | `@ag-ui/claude-managed-agents` |
| Interrupts | `@ag-ui/claude-managed-agents` |
| Turn time caps | `@ag-ui/claude-managed-agents` |
| Wiring the adapter into a self-hosted CopilotKit runtime | Quickstart code |
| Rendering the visual tools | Quickstart code |

The first five rows all concern the translation between Managed Agents and AG-UI, and that logic stays in the upstream package rather than in the repository. The last two rows are what the quickstart contributes: it plugs the adapter into a CopilotKit runtime that the developer hosts, and it draws the visual tools.

When the agent wants to show numbers, interactive charts appear inline in the conversation: payoff timelines, growth projections, budget breakdowns and scenario comparisons. Self-hosting means the developer runs the runtime process. Under `npm run dev` the runtime listens on port 8787 and the web app on port 5173. The agent loop and its container are a third piece, hosted by Anthropic and owned by neither the adapter nor the repository code.